A dynamic workflow, the Claude Code feature that runs a Claude-written orchestration script, is the right pick over a single agent or subagents in three cases. One is a task bigger than one context window. Another is verification that should be enforced by structure. The third is an orchestration worth keeping. The extra subagents cost substantially more tokens. Workflows need Claude Code v2.1.154 or later and are available on all paid plans, with Anthropic API access, and on Amazon Bedrock, Google Cloud's Agent Platform and Microsoft Foundry.